Developability values for de novo miniprotein binders are shown next to reference proteins for orientation and carry no pass/fail verdict in dossiers from Anthropic's binder-gauntlet skill. The stated reason is that no validated computational developability gauntlet exists for de novo miniproteins, and that flag sets made for antibodies, namely TAP and clinical-stage assay panels, are calibrated on IgG antibodies and do not transfer. This reasoning appears in the skill's file `references/honest-limits.md` in the life-sciences GitHub repository.